The design document for a release-notes generator has three assumptions: the agent gets a code repository attached, a stored secret lets it reach other services, and the platform pings the team's server when work finishes. The company runs on AWS, and the lead developer wants to check the plan before coding.

All three assumptions fail on Claude Managed Agents for Amazon Bedrock (beta). These features are not available there:

* Credential vaults
* Dreams
* Dynamic workflows
* Fast mode
* GitHub repository resources
* Session outcomes
* Webhook notifications

The plan relies on GitHub repository resources, credential vaults and webhook notifications, so it needs rework. For MCP tools, an AgentCore Gateway holds the credentials. AWS's page "Claude Managed Agents preview availability and limitations" says more about where Amazon Bedrock differs from the Anthropic-hosted service and what to use instead.